Nadia maintains a data-pipeline repository and wants a small audit script that records whether each shrinking of her Claude Code conversation was her idea or automatic, plus any note she typed along with it. A Claude Code PreCompact hook, a handler that runs just before the conversation is compacted, receives both details in its JSON input. Beyond the common input fields (`session_id`, `transcript_path`, `cwd`, `hook_event_name`), it gets `trigger` and `custom_instructions`:

```json
{
  "session_id": "abc123",
  "transcript_path": "/Users/.../.claude/projects/.../00893aaf-19fa-41d2-8238-13269b9b3ca0.jsonl",
  "cwd": "/Users/...",
  "hook_event_name": "PreCompact",
  "trigger": "manual",
  "custom_instructions": null
}
```

When `trigger` is `manual`, `custom_instructions` carries whatever Nadia wrote after `/compact`, and it is `null` if she wrote nothing. When `trigger` is `auto`, the field is `null` every time. Her script has to accept `null` under both triggers. A command hook reads this JSON from stdin.